**`default_headers` and `extra_headers` (Anthropic Python SDK)**

`default_headers` and `extra_headers` override headers, such as `anthropic-version`, that the Anthropic Python SDK sends to the Claude API. `default_headers` goes on the `Anthropic` client and applies to all its requests. `extra_headers` goes on one method call. Overriding default headers might result in incorrect types and other unexpected or undefined behavior in the SDK.

```python
from anthropic import Anthropic

client = Anthropic(
    default_headers={"anthropic-version": "My-Custom-Value"},
)

client.messages.with_raw_response.create(
    max_tokens=1024,
    messages=[{"role": "user", "content": "Hello, Claude"}],
    model="claude-opus-5-6",
    extra_headers={"anthropic-version": "My-Custom-Value"},
)
```